**Is a simple custom-tool streaming loop safe to ship?**

*Our Claude Managed Agents (beta) client in Python is one `with client.beta.sessions.events.stream(session.id) as stream:` block. It runs allowed custom tools, prompts on `ask`, and breaks when the turn ends. What will it miss?*

That basic loop has several gaps. It doesn't handle a dropped stream or a process restart. A tool error stops it, and so does a failed send. It also still runs a tool when an interrupt has closed the call before the tool starts, for example while someone is approving it.

For a client that real users depend on, where a call can need approval or take over 325 seconds, use a sturdier loop. It should keep each call's state from the session's own events so that it can reconnect or restart, and it should retry failed sends.